**`types.TextResourceContents` in the Python parsing pattern**

`types.TextResourceContents` is the type that a Python Model Context Protocol (MCP) client tests for when it parses a resource it has read from a server. Here `resource` is the first item of the read result's `contents`.

```python
if isinstance(resource, types.TextResourceContents):
    if resource.mimeType == "application/json":
        return json.loads(resource.text)

    return resource.text
```

Inside the `isinstance` check, a MIME type of `application/json` sends `resource.text` through `json.loads`. With any other MIME type, `resource.text` is returned without parsing.